**Q: Our Claude Code plugin marketplace lives in Azure DevOps, and the repo URL doesn't end in `.git`. Do I need to move it to another host or fake the suffix?**

Neither step is needed on a recent enough version. Claude Code 2.1.72 (March 10, 2026) added support for marketplace git URLs that have no `.git` suffix. Azure DevOps and AWS CodeCommit were the hosts named for this change, so your case is covered directly.

Check `claude --version` on each machine that uses the marketplace, since the support arrived in 2.1.72. The same release also improved marketplace clone failure messages to show diagnostic info even when git produces no stderr, which helps if a clone still fails.